**An onboarding conversation about agents, versions and overrides**

Priya, new to a team that builds on Claude Managed Agents (beta), asked her colleague Tomás to explain how the team's support bot was set up.

**Priya:** I see one agent ID used all over the codebase. What does it point to?

**Tomás:** It points to the agent, which is a versioned configuration that we reuse. The model, system prompt, tools, MCP servers and skills are bundled in it. Together they define the persona and capabilities, so they shape what Claude does during a session.

**Priya:** So we don't resend that configuration each time?

**Tomás:** No. We created the agent once, and we reference its ID whenever we start a session. With lots of sessions, that is easier to manage.

**Priya:** Ours shows `version` 4. Why?

**Tomás:** A new agent begins at version 1, and the number increments whenever an update changes the agent. Three updates have changed ours.

**Priya:** I want to test a different system prompt without touching what everyone else uses.

**Tomás:** Override it for your session only. That works for `system`, `model`, `tools`, `mcp_servers` and `skills`, and the agent itself isn't modified.

**Priya:** And if I override the model?

**Tomás:** Then your `model` value replaces the agent's `model` object completely. The agent's `effort` setting doesn't come along. If you want a particular level, state it in the override's object, for example `{"id": "claude-sonnet-5-6", "effort": "low"}`.